`Anthropic()` with no arguments is enough for a Claude API SDK client after `ant auth login`, because SDK calls pick up the saved OAuth profile automatically, just as later commands of the Anthropic CLI (`ant`) do. The login offers nothing to a script that reads `ANTHROPIC_API_KEY` directly. That variable belongs to a separate way of authenticating, in which you set an API key in the environment yourself.